The three-gate model describes how a connector, which links Claude Cowork to a tool such as Slack or Google Workspace, becomes usable for a person in an enterprise organization. At the first gate, an admin enables the connector org-wide. At the second, the user's role includes the connector. At the third, the user links their own account. The account-linking step has an exception: it does not fall to each user when the organization sets up managed authorization through its identity provider.